**Questions and Answers: Review Speed and Review Cost in AI-Native Engineering**

These answers draw on a July 21, 2026 article by Jason Clinton, Deputy CISO of Anthropic, about securing a development lifecycle in which Claude writes most of the merged code.

*Where does an AI-native team slow down?*
Clinton says that in his experience the test or CI (continuous integration) stage quickly turns into the most painful bottleneck. At Anthropic the limit showed once most developers were running multiple coding agents at the same time: the team's speed was capped by the speed of human code review.

*Did Anthropic remove human reviewers?*
No. Clinton states that human accountability is still central. Anthropic accelerated review by combining automated agentic reviews with deterministic ones, and it reserves human review for code that is regulated or truly critical.

*Is there evidence from another company?*
Clinton cites Intercom, which has shared that it auto-approves 19% of its pull requests. Intercom's deployment doubled, while downtime from breaking code changes dropped 35%.

*Does automated scanning get more expensive as output grows?*
It does, according to Clinton, because most scanning approaches are consumption based, whether they are agentic or deterministic. More code throughput brings higher costs, and teams will need to settle on a level of coverage that is appropriate for them.

*How does Anthropic treat that expense?*
Anthropic accepts that the cost will grow as its code velocity increases. It anticipates that the unit cost will fall. Clinton's reasoning is that models today are much better at coding than all models from a few years ago, and Anthropic expects that pattern to continue.